The stakeholder-update skill from Anthropic's Product Management plugin defines five audiences, each with its own style. Executives and leadership get high-level, outcome-focused, strategically framed and brief updates. The engineering team gets technical detail, implementation context, blockers and decisions needed. Cross-functional partners get context-appropriate detail centered on shared goals and dependencies. Customers and external readers get benefits, clear timelines and no internal jargon. The board gets a metrics-driven, strategic, risk-focused and very concise update.